Before an app built on Zoom's Electron Meeting SDK asks the meeting service to join or start a meeting, one condition has to hold: authentication of the SDK must already be complete. The join/start meeting API call follows that confirmation and does not precede it. This ordering comes from the Join Meeting Pattern, a five-step example that the partner-built Zoom plugin for Claude provides in the anthropics/knowledge-work-plugins GitHub repository, where ensuring SDK auth is step two and the join/start call is step three.